`inference_hooks_request_denied` is the Claude Compliance API activity type, returned by `GET /v1/compliance/activities`, for a request that Inference hooks inspection denied. The request was blocked. The optional `surface` field names the product surface that the request came from, for example `"claude-ai"` or `"claude-code"`. The optional `conversation_id` identifies the conversation that the denied request belonged to, when available, and its format depends on `surface`.